`low`, `medium`, `high`, `xhigh` and `max` are the five effort levels of Claude Opus 5.6. The effort level controls how much the model thinks, and `medium` applies when a Messages API request doesn't choose one. With the Python SDK, the level goes in the `output_config` argument of `client.messages.create`:

```python
client = anthropic.Anthropic()

response = client.messages.create(
    model="claude-opus-5-6",
    max_tokens=16000,
    messages=[{"role": "user", "content": "..."}],
    output_config={"effort": "medium"},
)
```